`client.beta.organization.claude_tag.bundles` is the beta resource for Claude Tag bundles in the Anthropic Python SDK, and five sub-resources hang off it: `plugins`, `repositories`, `credentials`, `domains` and `targets`. Each one manages a part of a single bundle, which is identified by its `bundle_id`. For that reason, every endpoint of the five begins with `/v1/organizations/claude_tag/bundles/{bundle_id}/` and continues with the sub-resource's name. With `client` as an SDK client instance, the attributes are:

```python
bundles = client.beta.organization.claude_tag.bundles

bundles.plugins
bundles.repositories
bundles.credentials
bundles.domains
bundles.targets
```